A newcomer to the Meta Ads by Markifact plugin in the Claude marketplace may need onboarding, and other users may want guidance on how the plugin's workflow runs. One included component serves both needs. It explains how to find marketing operations and run them, how to choose connections and accounts, and how to work with files. That component is called getting-started.